**Q: Which hooks ship with the Glean plugin for Claude, and when do they fire?**

There are two. A hook is a component that runs at a particular moment, and each name indicates which moment. `PreToolUse` runs before a tool call, and `SessionStart` runs when a session starts. The two hooks are one of three groups of components in the Glean plugin for Claude, next to six skills and six agents. The plugin itself is listed in the Claude plugin marketplace on claude.com and runs on the user's computer.